`SYSTEM`, the system prompt of the Claude Cookbook fraud-review agent for Claude Managed Agents and MongoDB Atlas, prescribes a fixed tool order for each transaction. The agent is told to call `get_transaction` first, then `verify_mandates`, then `hybrid_search_similar_frauds`, and then `detect_fraud_ring` on the sender's `account_number`. A failed mandate check means an immediate rejection that skips the remaining steps. Otherwise the prompt has the agent weigh the precedents, the ring signal, the amount and its confidence, and make exactly one terminal call: `escalate` or `record_decision`.